**Having the Claude API summarize a long agent conversation with your own prompt**

A long computer use session has to shrink its history without losing what the user asked for, what has been completed and where to resume. A developer can write a summarization prompt covering those points and let the Claude API run it whenever input tokens pass a trigger threshold. That text is passed as `instructions` in `context_management`. It is not added to the default summarization prompt but takes its place entirely, so the developer's sections are what the model follows. The feature is server-side compaction, which was in beta as of Anthropic's May 13, 2026 guidance.